**Q: I figured a key endpoint with a company-signed certificate forces us into pasting keys for Claude API federation. Any way around that?**

Yes. Workload Identity Federation has an optional `ca_cert_pem` string for issuers that serve TLS from a private certificate authority. You supply it when registering the federation issuer, and both JWKS modes that fetch keys over the network accept it. Those are `discovery`, where Anthropic follows your OIDC discovery document to the key set, and `explicit_url`, where Anthropic fetches the key set from a URL you give.

Reachability is still required: `discovery` needs the discovery document on the public internet, and `explicit_url` needs a publicly reachable JWKS. If Anthropic can't reach either one, `inline` is the mode to use.